For a game-modding helper, a hobbyist has been inventing his own schemas for "run this command", "edit this file" and "remember this". He wonders whether ready-made definitions exist and whether they would still act on his own machine.

Claude Platform offers these as client tools: Anthropic defines the schema, and his application executes each call. The following ones need no beta header:

| Tool | `type` |
| --- | --- |
| Memory | `memory_20250818` |
| Bash | `bash_20250124` |
| Text editor | `text_editor_20250728`, `text_editor_20250124` |
| Browser use | `browser_toolset_20260801` |
| Wait | `wait_20261101` |

He lists the ones he wants in the `tools` array of his Claude API request, alongside any custom tools he keeps, and writes the code that carries out the calls. The wait tool is part of async tools. Model support varies by tool and by tool version.